**A forecast that overstates cached input**

The finance sheet for a car-rental FAQ bot multiplies every model's input price by 0.10 to price the repeated policy text. On Claude Opus 5.6 the forecast for that line comes out at double the real charge.

The repeated text is billed as prompt cache reads, and their price as a share of base input differs by model:

- **5%:** Claude Opus 5.6, Opus 5.5, Sonnet 5.6 and Sonnet 5.5
- **2.5%:** Claude Fable 5.2, Fable 5.1, Mythos 5.2 and Mythos 5.1
- **10%:** other models

Claude Opus 5.6 has a base input price of $4 per million tokens, so its reads cost $0.20, not the $0.40 in the sheet. Claude Fable 5.2 lists $8 for input, and 2.5% of that is also $0.20. The fix is a rate column with one value per model in place of the single multiplier.